**Why reasoning settings should be fixed per route**

An application that adjusts its reasoning settings request by request loses its cached conversation history on the Claude API every time the value moves. Depending on the model, the loss goes further: where the thinking configuration is rendered before tools and system, cached tool definitions and the cached system prompt go too. Giving each route of the application one fixed configuration avoids these prompt-cache misses. The two top-level settings concerned are `thinking` and `effort`.